A process engineer at a bottling plant spends her days among industrial machines that report through Litmus Edge. She uses Claude for other work and wonders whether it can be connected to those devices at all, and where she would go to set that up.

The answer is Litmus MCP, a plugin listed on the Claude marketplace at claude.com/marketplace/plugins/litmus-mcp. Its listing describes it in one line: "Connect Claude to Litmus Edge industrial devices through your Litmus MCP Server."

The words "your Litmus MCP Server" matter for her planning. The plugin reaches the devices through a server that she runs on her own network, so she needs that server as well as the plugin. To add the plugin, she opens its marketplace page and selects the "Add to Claude" link, which opens in a new tab.